Priya runs marketing for a small candle company. She spends her mornings working in Claude and her afternoons in the account she uses to message customers, and she would like those two places to connect. Her messaging account is with Attentive, and the Claude marketplace has a plugin listing for it. The listing carries the tagline "Attentive, inside the AI tools you already use."

The piece that makes the link is the Attentive MCP server, which connects an Attentive account to Claude and other AI assistants. Priya can find the listing at https://claude.com/marketplace/plugins/attentive, where an "Add to Claude" link opens in a new tab. Because the server works with other AI assistants too, the connection is not limited to Claude.